**The `x-amz-security-token` header**

`x-amz-security-token` is the header that carries the AWS session token in an Update Agent request on Claude Platform on AWS. Update Agent is the beta Managed Agents endpoint `POST /v1/agents/{agent_id}`. In curl the header is filled from an environment variable:

```bash
-H "x-amz-security-token: $AWS_SESSION_TOKEN"
```

It accompanies the SigV4 options `--aws-sigv4` and `--user`, which hold the signing scope and the access key pair.